A constant at the top of a deploy script for a subtitle-editing service holds a header value, and nobody remembers which resource it belongs to. It was copied from older `curl` calls when the team moved to the Anthropic CLI (`ant`), and it gets passed on every agent and session command.

The constant can go. For commands under the `beta:` prefix, which covers agents, sessions, environments, deployments, vaults and memory stores, `ant` sends the right `anthropic-beta` header automatically:

```sh
ant beta:agents retrieve --agent-id agent_01...
ant beta:sessions:events list --session-id session_01...
```

Neither line needs a header flag. `--beta <header>` exists for overriding the value that the CLI would choose, so it belongs only in a command that deliberately needs a different one.